Instead of leaving a process running all night, the developer of an astronomy-club observing planner wrote a small launcher that starts a job runner only when there is work. The planner's agent should also read its saved notes about members' telescopes, and she wonders what the launcher has to hand over.

In Claude Managed Agents (beta), the runner is a self-hosted worker, the unit of work it claims is a work item, and the saved notes are a memory store. When your own code launches the worker, that code must forward the work item's secret to it. This is one of four requirements for memory stores in a self-hosted sandbox.

The others are a worker that mounts memory stores (`ant` CLI 1.33.0 or later, or `EnvironmentWorker` from the Python, TypeScript, or Go SDK), a POSIX filesystem, and a writable `/mnt/memory` directory.